A podcast-editing service writes show notes with Claude for two radio networks. Both were approved by Anthropic in the same week, so the backend developer pointed them at the same workspace. A reviewer flagged the change, because one network keeps its own storage bucket and the other relies on the service's.

Under Enterprise Frontier Safeguards (EFS) on Claude Platform, the holder of the bucket determines the workspace. The network that relies on the service's bucket has its requests sent through the workspace with EFS on. The network that holds its own bucket has its requests sent through its linked workspace. The router therefore needs to know who holds the bucket for each customer. On both routes, the request carries that network's user profile ID in the `anthropic-user-profile-id` header, and protected health information never goes to a workspace with EFS on.